**Tool Reference for Scribe MCP**

The Claude marketplace listing for Scribe MCP (claude.com/marketplace/plugins/scribemcp) describes itself with the line "Connect work optimization insights, mapped workflows, and Scribe guides." It links Claude to that Scribe material through 11 tools. The listing gives the tools as a single list of names, and the groups below sort them by the subject that appears in each name.

*Documents: five tools*

- `search_documents`
- `list_all_documents`
- `read_document`
- `show_document`
- `update_document_sharing`

This is the largest group. Its names begin with five different verbs: search, list, read, show and update. The names `read_document` and `show_document` belong to two separate tools.

*Activity: three tools*

- `search_my_activity`
- `read_activity_steps`
- `create_scribe_from_activity`

Each of these names contains the word "activity," and `create_scribe_from_activity` is the only one of the 11 whose name begins with "create."

*Teams and feedback: three tools*

- `list_teams`
- `list_team_folders`
- `send_feedback_to_scribe`

Two of these names refer to teams, one to the teams themselves and one to team folders. The third refers to sending feedback to Scribe.

Five document tools, three activity tools and three tools for teams and feedback account for the full set of 11 in Scribe MCP. Across the set, three names start with "list," two with "search," two with "read," and one each with "show," "send," "create" and "update."